**Q: How many analytical sections does a Clinical Trial Forecast report plan get, and what decides them?**

A: Between 4 and 7. The `forecast_scope.md` prompt of the Clinical Trial Forecast skill, in Anthropic's anthropics/life-sciences repository, has Claude list them under `sections` in the `report` field of `project.json`. Each one has a snake_case `id`, a `title` and a `question`. The sections are the questions that the parameters of the forecast's simulation model rest on, written so that the research loop can fill them. Claude is told to adapt them to the particular trial and not to add a section that the model would not use.